**Q: I assumed that as long as we stay under our Zoom account's per-second limit, nothing else can cap us. True?**

That assumption is mistaken. The rate limiting guide in the Zoom plugin (Anthropic's knowledge-work-plugins repository) describes per-user daily limits that are separate from the account-level rate limits:

| Operation | Limit |
|---|---|
| Meeting/Webinar Create/Update | 100/day per user |
| Registrant Addition | 3/day per registrant |
| Registrant Status Updates | 10/day per registrant |

All three reset at 00:00 UTC. An integration can therefore sit well below the account's per-second rate and still run out of meeting updates for one user, or of additions for one registrant, until that reset.